**Three files at risk when release preparation is repeated**

Edits can be lost in two ways when you retry preparing a Docker Compose release of self-hosted Claude Managed Agents. The new `.env` and `compose.config.yaml` get overwritten on each run, which is why changes to them should be saved before retrying in the same terminal. A fix to the new `docker-compose.yml` disappears if the archive is extracted again. So when `keep-names.sh` or `cp` failed, follow the error, put database or volume names in the old `.env` only on its request, and repeat just that pair from the old Compose directory. A `tar` failure calls for fixing the cause and rerunning everything.